An administrator at a logistics firm is setting up a new area for the dispatch team and asks, in the same request, that Anthropic's staff review be switched off for it. The call comes back with HTTP 400 and the code `approval_required`.

She is calling Create Workspace, the beta Claude API endpoint at `POST /v1/organizations/workspaces`. The setting involved is `inference_data_privacy.human_review`, which controls whether Anthropic's human review applies to the Workspace. The `inference_data_privacy` field requires `efs-2026-10-01` in the `anthropic-beta` header.

Turning human review off needs Anthropic's approval for the organization. The value `approval_required` in `error.details.error_code` means her organization doesn't have that approval. Her next step is to contact Anthropic support and request it. Human review is off only while the setting is `disabled` and Anthropic's approval stands.